`type` and `message` are always present in the top-level `error` object of a Claude API error, which is always JSON. Beside that object, `request_id` supports tracking and debugging. Under the API versioning policy, values in these objects can expand and new `type` values can appear.

```json
{
  "type": "error",
  "error": {
    "type": "not_found_error",
    "message": "The requested resource could not be found."
  },
  "request_id": "req_011CSHoEeqs5C35K2UUqR7Fy"
}
```